Leads of 5.2 points over Claude Sonnet 5.5 at `high` effort and 2.8 points over Claude Opus 5.5 at `medium` both survived their 95% intervals, 4.0 to 6.5 and 1.4 to 4.3 respectively. Anthropic computed them task by task, before rounding, on the 44 research tasks that all settings answered and that the Claude Opus 4.6 judge graded completely. The model that earned those margins on DeepResearch Bench II on November 3, 2026, was Claude Fable 5.1 at `high`.